**Multiple-choice self-test: Security posture activities in OCSF**

These questions cover Anthropic's mapping from Compliance API Security posture activities to OCSF 1.6.0, a release of the Open Cybersecurity Schema Framework, which is an open schema for security events.

1. An `org_security_control_attestation_updated` activity arrives with an `action` other than `attested`, `changed`, `renewed`, `cleared` or `lapsed`. Do you (a) skip it, (b) treat it as Update, or (c) map it to Other?
2. Is `type_uid` (a) copied from `type` or (b) computed?
3. What fills `entity.uid` on an attestation event: (a) `id`, (b) `control`, or (c) `organization_uuid`?
4. A `created_at` has fractional seconds `.517908`. Does `time` end in (a) `517` or (b) `518`?
5. Which OCSF release holds the originating system's identifier in `metadata.original_event_uid`: (a) 1.6.0 or (b) 1.7.0?

**Answers**

1. (c). Use `activity_id` `99`, `type_uid` `300499`, and the action's text as `activity_name`.
2. (b). The formula is `class_uid * 100 + activity_id`. For class `3004`, `attested` gives `300401`, `changed` and `renewed` give `300403`, `cleared` gives `300404`, and `lapsed` gives `300411`.
3. (b). The managed entity is the organization's attestation for a control, with `entity.type_id` `99` (Other) and `entity.type` `Security control attestation`. The `control` value is copied unchanged.
4. (a). The RFC 3339 string is converted to milliseconds since the Unix epoch and truncated, not rounded. The full string remains in `metadata.original_time`.
5. (b). In 1.7.0, `metadata.uid` identifies the OCSF event itself. A later release, 1.9.0, deprecates `actor.app_name` in favor of `actor.application`.